**Q: I've worked with plenty of APIs. For Zapier's `selected_api` value in the build-connector skill, can I just derive it from the app name, like `GmailCLIAPI` for Gmail?**

That guess would be wrong: Zapier's own example is that Gmail is `GoogleMailV2CLIAPI`, not `GmailCLIAPI`. The build-connector skill in Anthropic's small-business plugin says `selected_api`, the identifier for an app, must come verbatim from the `discover_zapier_actions` call and must never be guessed or constructed. That same call is how the skill checks whether an app is on Zapier. Claude passes the exact product name and reads back the read, write and search action totals and the category. If nothing comes back, the app isn't on Zapier.